While reviewing a usage export, a platform engineer at a bank notices a busy entry called `third-party` and goes looking for whoever installed something by that name. Nobody did.

In results from Get Plugin Usage (`GET /v1/organizations/analytics/plugins`, part of the Claude API's beta organization analytics), `third-party` is an aggregate bucket and not a plugin. It gathers plugin activity from any surface for which the reporting client supplied no plugin name. The label does not mean that the activity came from outside the company: the organization's own plugins can contribute both to their own named rows and to this bucket. A plugin that the engineer's team built may therefore have part of its activity counted under `third-party`, so its named row alone may not show all of its use.